"Confirm the channel and I will post exactly this" is a sentence that Claude for Manufacturing skills must not say. It promises a capability the plugin lacks, and the person ends up waiting for a post that never comes. When asked to post to a channel, send mail, close a ticket or update a record, a skill instead supplies text ready to use, marks it as a draft where it is one, and states that the user takes the action. The rule comes from the plugin's `command-center.md`.